# How to remove a Slack channel from Claude Tag

Removing a Slack channel through the Claude Tag beta API is permanent, and the API enforces a specific order.

**1. Check whether the channel is enabled.** Read the channel with `include_inherited=true`, which returns the settings that apply after inheritance from higher settings levels.

```
GET /v1/organizations/claude_tag/slack_channels/{id}
```

While `enabled` resolves to `true` in that view, removal is refused with 400 and `error.details.error_code` set to `slack_channel_enabled`. The check exists so that a channel in use is not removed by mistake.

**2. Set `enabled` to `false` on the channel.** Update Slack Channel changes the settings the channel stores.

```
POST /v1/organizations/claude_tag/slack_channels/{id}
```

**3. Send the removal.**

```
DELETE /v1/organizations/claude_tag/slack_channels/{id}
```

The channel's stored settings and its Bundle Targets are deleted at once. Its sessions and their transcripts, its memory, its routines and the artifacts published from it are then deleted in the background. Nothing deleted can be restored. The Slack channel itself and its messages are left as they were.

**4. Expect 404 afterwards.** As soon as the request returns, the identifier returns 404, and so does a second removal of the same channel.

Two kinds of channel cannot be removed this way, and both return 400: a group direct message, and a channel that holds configuration this API does not manage.

**Warning.** Removal does not keep Claude out of a channel. The `enabled: false` set in step 2 is one of the channel's own settings, so the removal deletes it too. The channel then inherits again, and the next time Claude is used there it can set the channel up anew under a new identifier.